**How to change the files on a running Managed Agents session in PHP**

In Claude Managed Agents, a session resource is something attached to a session, such as an uploaded file. With the Claude PHP SDK, the set of resources can change after the session has been created. Three methods under `$client->beta->sessions->resources` cover the work: `add`, `list` and `delete`.

**1. Attach the file.** Call `add` with the session ID first, then `type: 'file'` and the `fileID` of a file that has already been uploaded. The result is a resource object with its own identifier, which looks like `sesrsc_01ABC...`.

**2. Check what is attached.** Call `list` with the session ID and read the `data` property. Every entry has a `type`. Memory store entries, whose type is `memory_store`, carry no `id`, so the loop passes over them before printing.

**3. Detach the file.** Call `delete` with the resource ID as the positional argument and the session ID as the named argument `sessionID`.

```php
$resource = $client->beta->sessions->resources->add(
    $session->id,
    type: 'file',
    fileID: $file->id,
);
echo "{$resource->id}\n"; // "sesrsc_01ABC..."

$listed = $client->beta->sessions->resources->list($session->id);
foreach ($listed->data as $entry) {
    if ($entry->type === 'memory_store') continue; // has no id
    echo "{$entry->id} {$entry->type}\n";
}

$client->beta->sessions->resources->delete($resource->id, sessionID: $session->id);
```

The argument order shifts between these calls. In `add` and `list` the session ID leads, while in `delete` the leading value is the `sesrsc_` identifier that `add` returned. The file ID is used only when attaching, so keep `$resource->id` if the file will be detached later.